`bedrock-runtime-fips.<region>.amazonaws.com` and `bedrock-fips.<region>.amazonaws.com` are the FIPS endpoints that Claude Desktop on third-party (3P) contacts when the provider is Amazon Bedrock and the region is an AWS GovCloud region (`us-gov-*`). The app selects them automatically. They stand in for the standard hosts, `bedrock-runtime.<region>.amazonaws.com` and `bedrock.<region>.amazonaws.com`, so they're the Bedrock hosts to allow on the perimeter firewall for those regions.